# Review of a draft onboarding note about Claude data exports

A colleague drafted a note for people joining an organization on a Claude Enterprise plan. Each line is followed by a review comment. The comments hold for Team plans too.

> "Export your personal account first so that your work can come with you."

Not needed. A person joining a Team or Enterprise organization can bring much of their work straight into its workspace without an export. Add both caveats: some things don't move, and the personal account and the organization must use the same email address.

> "If you have two personal accounts, merge them by importing one export into the other."

Remove this. Exported data can't be imported into another personal Claude account, and migration between personal accounts is unsupported.

> "A member's export is a complete backup."

Too strong. Once an owner has enabled member exports, a member gets their own chats and links to artifacts they own. Contents of uploaded files are excluded, and the links may not open after the member leaves the organization.

> "Profile activity isn't exported."

Incorrect. The export includes the Claude profile, a list of artifacts the person added or asked to add to their profile or Explore, and their hearts. A heart is shown with when it was given, and with the artifact's link if the artifact is still public.

> "The Primary Owner clicks "Export data" in personal settings."

Primary Owners don't see that button. They export the whole organization's data from Organization settings > Data and privacy.